To find out when someone was last active in Claude Desktop, how many sessions and tokens they used, or when Claude Code last downloaded the organization's settings for them, an administrator of a third-party (Desktop 3P) deployment picks a period at the top of the **Desktop usage** page. Members appear by name and email if they either reported usage or downloaded settings in Claude Code within that period. These per-member rows make up the **Team** table.